Picture a rollout in which the status in Amazon Bedrock reads `enabled` on day one and the company's own Amazon S3 bucket gets connected a week later. For that whole week, copies of prompts and responses land in storage that AWS manages. The safeguards are not live during those days, whatever the status says. Only from the moment of the bucket connection is the company running Enterprise Frontier Safeguards (EFS), the beta feature it set out to use on Bedrock.